`messages.push({ role: "assistant", content: response.content })` is the line that keeps a compacted conversation intact in the Claude TypeScript SDK. Compaction is the Claude API beta (Fable / Mythos 5/5.1/5.2, Opus 4.6+, Sonnet 4.6+) that summarizes earlier context on the server and returns a `compaction` block among the response's content blocks. Pushing the entire array carries that block into the history, where it must be preserved for subsequent requests. Pushing an extracted string instead leaves it behind.

```typescript
// Right: the full array, including any compaction block
messages.push({ role: "assistant", content: response.content });
```